The `status` field of a spend limit increase request in the Claude Enterprise Admin API takes three values: `pending`, `approved` and `denied`. The request is a member's ask for a higher cap on usage credit spending, and `pending` means that it awaits admin action. Both `approved` and `denied` are terminal, so a request in either state does not change status again. Each member has at most one `pending` request at a time. This API is in public beta and is open to organizations on Enterprise plans with usage credits enabled.